**Q: I'm new to background sessions in Claude Code. Is there a folder where Claude can jot down notes or intermediate files without stopping to ask my permission every time?**

Yes. Every Claude Code background session, meaning a session listed in agent view (`claude agents`, in research preview), has a scratch directory at `~/.claude/jobs/<id>/tmp/`, where `<id>` identifies the session. Claude's `Write` and `Edit` tool calls in that directory don't prompt for permission.

Treat the folder as temporary, because Claude Code removes it when the session is deleted. Copy out anything you want to keep before deleting the session. The path assumes the default config directory, and `CLAUDE_CONFIG_DIR` moves session state elsewhere if you set it. From a shell command inside the session, the same folder is `$CLAUDE_JOB_DIR/tmp`.